On a PHP community forum, a developer wants each post labeled with a topic and a yes-or-no spam flag. The plan so far is to write a JSON description of those fields plus a mapper that copies decoded values into an object.

The Claude PHP SDK's support for structured outputs, which hold Claude's response to a schema, covers both ends. It reads the PHP 8 property types of a model class, derives a JSON schema from them, and transforms that schema. After the call, `$message->parsedOutput()` returns a typed instance of the class; if parsing fails it returns `null` or an error array.

```php
use Anthropic\Lib\Concerns\StructuredOutputModelTrait;
use Anthropic\Lib\Contracts\StructuredOutputModel;

class PostLabel implements StructuredOutputModel
{
    use StructuredOutputModelTrait;

    public string $topic;
    public bool $is_spam;
}

$message = $client->messages->create(
    maxTokens: 1024,
    messages: [['role' => 'user', 'content' => 'Label this post: Best soil for tomatoes?']],
    model: 'claude-opus-5-6',
    outputConfig: ['format' => PostLabel::class],
);

$label = $message->parsedOutput();
```